`str_replace_based_edit_tool` is the name to give the text editor tool when migrating Messages API code from Claude Opus 4.1 or earlier to Claude Fable 5.2. Any code that uses the editor's `undo_edit` command has to be removed. The rename accompanies a wider update in which the text editor, code execution, and computer use tools all move to their latest versions.